**Research preview status of MCP tunnels**

Research preview is the current release stage of MCP tunnels on Claude Platform. Trying the feature takes an access request, submitted through the form at https://claude.com/form/mcp-tunnels. That stage applies to the Claude Platform version of tunnels, including its Docker Compose deployment on a VM. Claude Enterprise is handled separately, under its own offering named MCP tunnels in Claude Enterprise.